An accounting firm runs an invoice-matching agent on its self-hosted Claude Managed Agents server. The developer has been pasting invoice text into chat messages and copying totals back out of the agent's replies by hand, and she wonders whether files can travel in both directions instead.

They can, by two routes. On a self-hosted Claude Managed Agents server, data enters a session and leaves it through the sandbox's working directory or through the Files API. A session is one running piece of work for an agent, and its built-in tools, such as `bash`, run on a worker that serves the session's environment. She picks one of the two routes to deliver the invoices, and the agent's finished report comes out through the working directory or the Files API as well.